**`DeletedRBACGroup` object**

`DeletedRBACGroup` is what the Claude API's Delete RBAC Group endpoint returns, with HTTP 200, after a successful deletion. It has three fields: `type`, `rbac_group_id` and `id`. The `type` field is always `"rbac_group_deleted"`. The `id` field is deprecated and matches `rbac_group_id`.

```json
{
  "id": "rbac_group_012rppKaSVsmTo6NqRDXQXNF",
  "rbac_group_id": "rbac_group_012rppKaSVsmTo6NqRDXQXNF",
  "type": "rbac_group_deleted"
}
```

The endpoint is limited to Claude Enterprise organizations.